# Troubleshooting access and files in Claude Cowork

Cowork is a workspace in Claude that can run multi-step tasks such as a market sizing analysis. The entries below cover access, files and task status.

**Cowork does not seem to be available on web or mobile.**
The Claude Desktop app offers Cowork. Web and mobile access works through remote sessions, so check whether remote sessions are available for your plan.

**The analysis ignores my company's research or templates.**
Confirm that you gave Cowork access to them. Download Claude Desktop, start a Cowork session and select **Work in a folder** in the chat bar. Single files can be attached with the **+** button. A generic result is a reason to add material, because more context produces a more targeted analysis.

**Claude is not reading local files or saving deliverables.**
For a task started from Claude Desktop, both directions run through the app while it is open: Claude reaches files on your computer that way and saves finished files the same way. Check that the app is still open.

**I am unsure where my files are processed.**
Starting a task from the desktop app does not mean that processing stays on your machine. The files Claude uses are processed on Anthropic's servers.

**I cannot tell whether a running task is waiting for me.**
Look at the sidebar, where a grey dot appears when the task needs attention. There is no need to watch the task continuously, and you can open a new session from the sidebar to do other work while it runs.